A support-tooling developer keeps a separate spreadsheet that maps each agent session on Amazon Bedrock to a ticket stage and an assigned reviewer. He would rather store those labels on the session and edit them one at a time.

Claude Managed Agents on Amazon Bedrock (beta) supports that with `metadata`, a map of keys to string values. In Update Session (`POST /anthropic/v1/sessions/{session_id}`), the field holds changes to the metadata. A key set to a string is added or replaced, and a key set to null is deleted. This body sets `stage` and deletes `reviewer`:

```json
{
  "metadata": {
    "stage": "resolved",
    "reviewer": null
  }
}
```

When he updates something else, such as the title, he omits `metadata` and it stays as it is. He should not set the whole field to null, because that does not clear it.